**Q: I need the spoken words as text I can paste into a document. That's VideoDB's /subtitles command, isn't it?**

No, that is a different command. In the VideoDB plugin for Claude, `/subtitles` burns subtitles into a video, so the words end up in the video itself. Its usage is:

```
/videodb:subtitles <YouTube link, URL or m- id> [style, e.g. "white on black box" or "translate to Spanish"]
```

The bracketed part sets the style, with "white on black box" and "translate to Spanish" as the listed examples. For the transcript as text, which is what you need for your document, the plugin's marketplace listing says to use `/videodb:transcript` instead.